**Our Zoom Video SDK app on Linux needs real windows and buttons, not just a headless bot. Is there a starter project?**

There are two. For applications that need a graphical user interface, the video-sdk/linux skill in the Zoom plugin (anthropics/knowledge-work-plugins repository) names a Qt quickstart template and a GTK quickstart template. The Qt one is at https://github.com/tanchunsiong/videosdk-linux-qt-quickstart and is the option that the skill marks as recommended. The GTK one is at https://github.com/tanchunsiong/videosdk-linux-gtk-quickstart. The two draw video differently: the Qt template renders with QPainter and QImage, while the GTK template uses SDL2 and Cairo. Both use ALSA for audio.